Logs from an inventory-management agent show a repeating pair: a short request fails with 404, a full resend succeeds, and the next short request fails again. Every turn now takes two calls.

The agent uses message threads, the Claude Messages API beta (`message-threads-2026-08-12`) that stores a conversation briefly. A replay is the full resend in a new create request. When the continue request right after a replay returns `thread_not_found` again, it signals a conversation the API can't store. The hand-written pattern tracks this with a flag and stops threading. In Python, with `previous_id` as the last response `id` and `code` from `error.details.error_code`:

```python
# after a create request succeeds
replayed = previous_id is not None

# after a continue request succeeds
replayed = False

# when a continue request fails
if code == "thread_not_found" and replayed:
    threaded = False
```

From then on the agent sends the whole conversation without `thread`, one call per turn.